The Clio plugin for Claude supports document review at scale. A user puts the same questions to a whole set of contracts or filings, and the result is a review table. Each document occupies one row of that table and each question occupies one column. The plugin's tool list includes `read_review_table`.